An in-house counsel gets a new dispute on Friday afternoon and asks for an argument draft right away, before the matter has been logged anywhere.

The brief-section-drafter skill in Anthropic's claude-for-legal GitHub repository has a conflicts gate that it calls unbypassable. Before drafting, it tells Claude to look for the matter slug, the matter's identifier, in this file:

```
~/.claude/plugins/config/claude-for-legal/litigation-legal/matters/_log.yaml
```

If the slug isn't there, Claude is to refuse and route the user to intake:

> "I don't see [matter slug] in the matter log. Run `/litigation-legal:matter-intake` first so the conflicts check runs and the matter workspace is set up. I won't draft substantive work product on a matter that hasn't been intaken — the conflicts check is the gate."

The counsel's next step is to run `/litigation-legal:matter-intake`, then ask for the draft again.